A progress display for a dynamic workflow run in Claude Managed Agents (beta) needs to know which stages the workflow has declared and what each one is called. That information comes when the run is announced: the `workflow_run.created` event includes a `phases` list, in which each declared phase is described by an `id`, a `name` and a `description`. A client should also be ready for that list to have no entries.